**Printing the variable shows nothing useful, yet the request authenticates**

An agent in Claude Managed Agents can print an API key variable in the sandbox and see only a meaningless stand-in value, while its request to the service still carries the real key. The stand-in is replaced as the request exits the sandbox (at egress), only for the credential's allowed hosts and only in request headers and body. A secret placed in the URL path is never filled in. This is the behavior of an `environment_variable` vault credential, whose `secret_name` sets the variable's name.